Employees of a regional airline paste all sorts of text into Claude, and a developer there has been reading usage samples the next day to catch requests that break house rules. She would rather decide before Claude does any work.

Inference hooks do this, and they are offered to Claude Enterprise organizations only. The organization names an AI security server, a service of its own choosing that judges each checked item. While enforcement is on, every checked item is sent to that server and held until an allow or deny verdict comes back, and Claude processes it only afterward.

By default the checked items are prompts and tool calls. Checking uploaded files, along with their Microsoft Purview sensitivity labels (MIP labels), is possible too, but that part is in beta. Setup happens in claude.ai and needs an Owner or Primary owner.